Effort is broader than a thinking control. On the Claude API the setting determines how many tokens a Claude model spends in total, across three kinds of output: thinking, text and tool calls. The split among the three is not fixed; the proportions differ by model. A change of level can therefore show up in the length of replies and in tool calls as well as in reasoning, and the mix seen on one Claude model may not carry over to another.